**Identifying the agent behind a request in Claude Code**

An agent ID and a parent agent ID appear in two places from Claude Code 2.1.139 onward. In OpenTelemetry (OTEL) data, they are attributes on the `claude_code.llm_request` span:

```
agent_id
parent_agent_id
```

On the API side, requests sent by subagents include the IDs as headers. Those headers are `x-claude-code-agent-id` for the agent and `x-claude-code-parent-agent-id` for its parent.